**`research_subagent` in Anthropic's parallel research example**

`research_subagent` is the worker function in the parallel research code of Anthropic's article "Building multi-agent systems: When and how to use them" (January 23, 2026). Every call handles one facet of a larger query in its own context window. It sends a request through `client.messages.create` on an `AsyncAnthropic` client, with model `claude-sonnet-5-5`, `max_tokens=4096`, and two tools, `web_search` and `read_document`. Only the extracted findings are returned.

```python
from anthropic import AsyncAnthropic

client = AsyncAnthropic()

async def research_subagent(facet: str) -> dict:
    """Each subagent has its own context window"""
    messages = [
        {"role": "user", "content": f"Research: {facet}"}
    ]
    response = await client.messages.create(
        model="claude-sonnet-5-5",
        max_tokens=4096,
        messages=messages,
        tools=[web_search, read_document]
    )
    return extract_findings(response)
```